**Three levels for deleting Zoom Contact Center inbox messages**

Removing one inbox message in the Zoom Contact Center API takes `DELETE /contact_center/inboxes/{inboxId}/messages/{messageId}`, named `inboxMessageDelete`. One level up, an inbox's messages are deleted with DELETE on `/contact_center/inboxes/{inboxId}/messages` (`inboxMessagesDelete`) and listed with GET on it (`listInboxMessages`). At the account level, with no inbox ID in the path, `/contact_center/inboxes/messages` lists messages on GET (`listInboxesMessages`) and deletes them on DELETE (`inboxesMessagesDelete`). The three delete operation IDs differ only in their plurals, as recorded in the Zoom plugin of Anthropic's knowledge-work-plugins repository.